A museum archivist has a shelf's worth of digitized exhibition catalogues and wants to ask Claude things like which shows featured a certain sculptor. Pasting in one file at a time is slow, and the answer may sit in any of them.

Retrieval Augmented Generation (RAG) suits the job because it is not tied to a single file. Each catalogue is broken into smaller pieces called chunks, a search mechanism finds the chunks relevant to the question, and only those go into the prompt. This scales to very large documents and to multiple documents, and it works across whole document collections. It also lets Claude focus on only the most relevant content, in this case the passages that mention the sculptor. The museum's developer needs to set up the chunking and the search first.